To tier a lesson using standards from the Learning Commons Knowledge Graph, Claude needs to know which calls to make for each subject. The `k12-lesson-differentiation` skill, published in anthropics/k12-teacher-skills on GitHub, keeps those subject-by-subject call sequences in a reference file named `learning-commons-kg.md`. Whether the file gets used depends on one condition: the Knowledge Graph connector has to be available during Step 2. If the connector is not connected, the skill ignores the whole file and relies on the fallback that SKILL.md describes for Step 2.